The weekly reliability chart for a wedding-seating planner shows a failure rate of 100%, although couples keep receiving finished table plans. Its developer counts every ended agent session as a crash.

The mistake lies in how Claude Managed Agents reports the end of a session. The event `session.status_terminated` is sent when a session completes and also when it ends in error, so the event type cannot feed a failure metric. The chart needs other evidence of how the job went. Errors that occur during processing have their own event, `session.error`.

One conclusion holds in both cases: a terminated session is irreversibly unusable. If a couple later asks to move an aunt to another table, the planner cannot continue in the session that produced the plan, however cleanly that session ended.